**Self-test: `stop_reason` and output limits on the Claude Messages API**

`stop_reason` is the response field that tells you why Claude stopped generating. Answer each question before reading the solution. Code uses the Anthropic Python SDK.

**1. A streamed response emits many events. Which one holds the stop reason?**
Only `message_delta`. The initial `message_start` event shows `null`, and the remaining events omit it.

**2. Users paste documents of unknown length, and you want the longest possible output. Must you count input tokens first?**
No. Set a large `max_tokens`. The stop reason `model_context_window_exceeded` signals that the response generated as many tokens as the model's context window allowed for that input.

**3. How do you interpret the result of this call?**

```python
response = client.beta.messages.create(
    model="claude-opus-5-6",
    messages=[{"role": "user", "content": prompt}],
    max_tokens=20000,
)
```

Match on `response.stop_reason`. `model_context_window_exceeded` means the context limit was reached, `max_tokens` means exactly the requested tokens were generated, and other values are treated as natural completion. `response.usage.output_tokens` gives the count.

**4. A loop re-requests truncated output with `max_attempts=3` and `max_tokens=4096`. What does each pass do, and when does the loop end?**
Each pass appends the response's text block to the full response. The loop breaks as soon as `response.stop_reason != "max_tokens"`, and it never sends more than three requests.

**5. When are the steps in answers 3 and 4 replaced?**
They are replaced when the request enables Resumable Messages, which are in beta. That feature has its own steps for `max_tokens` and `model_context_window_exceeded`. It also leaves the incomplete block out of `content`, so the loop in question 4 can lose text.